**Inside `run-tests-async.sh`**

`run-tests-async.sh` is a Bash script for an async (background) `PostToolUse` hook in Claude Code. It reads the hook input from stdin, extracts the file path with `jq`, exits 0 unless the file is `.ts` or `.js`, runs `npm test`, and reports the outcome to Claude through `additionalContext`.

```bash
#!/bin/bash
INPUT=$(cat)
FILE_PATH=$(echo "$INPUT" | jq -r '.tool_input.file_path // empty')

if [[ "$FILE_PATH" != *.ts && "$FILE_PATH" != *.js ]]; then
  exit 0
fi

RESULT=$(npm test 2>&1)
EXIT_CODE=$?

if [ $EXIT_CODE -eq 0 ]; then
  MSG="Tests passed after editing $FILE_PATH"
else
  MSG="Tests failed after editing $FILE_PATH: $RESULT"
fi
jq -nc --arg msg "$MSG" '{hookSpecificOutput: {hookEventName: "PostToolUse", additionalContext: $msg}}'
```